**Customer-managed encryption key: Console or support?**

*Q: Console org uses a customer-managed encryption key. Want sign-up from our connector. Where do I submit?*

Go to Anthropic support. A Claude Console organization with a customer-managed encryption key can't submit connectors in the Console, and contacting support takes the place of that submission.

Sign-up from your connector is the feature in which Claude offers **Continue with Claude** in a dialog box to people who add your connector. It belongs to signing in with Claude, a Beta Service whose behavior can change and which might not be suitable for production use. The same restriction covers other data settings on the Console organization, such as zero data retention and HIPAA readiness.